A game studio's custom agent harness tidies its transcript before every request. It deletes old reminders and rewrites earlier messages to keep things neat. After the studio moves to Claude Fable 5.1, requests begin failing with an error containing:

```text
bound to a different conversation
```

The remedy is to keep the conversation history append-only, meaning new entries go on the end and existing ones stay untouched. Editing an earlier turn invalidates the thinking blocks that came after it. A harness that edits prior turns between requests should make this change on Claude Fable 5.1.

In practice, each assistant turn goes back exactly as the Claude API returned it. Temporary reminders can become turn-scoped system messages (`clear_at: "next_user_message"`, beta header `mid-conversation-system-clear-at-2026-08-21`). Old copies stay in the `messages` array unchanged; once cleared, the model doesn't see them and they cost no input tokens.